A developer running a recipe-suggestion app finds one Claude API call that behaved strangely last Tuesday. She wants to ask Anthropic support about it, but her logs hold only a rough timestamp and a description of the prompt.

What she needs is the request ID. Every Claude API response includes a `request-id` header, and its value is unique to that request. It looks like this:

```text
req_018EeWyXxfu5pfWkrYcMdjWG
```

When a call fails, the same identifier also appears in the error response body, in a field named `request_id`. The header name uses a hyphen and the body field uses an underscore, but the value is identical.

She can change her logging to save the identifier for each call. The next time she contacts support about a specific request, she includes that ID in the message, which helps get the issue resolved quickly.